**The tool made no difference to my eval score. Is the model just unable to use it?**

*I gave my Claude agent a new tool and the eval came back as if nothing had changed. I'm ready to write this off as a model limitation.*

Hold off on that conclusion and check the wiring. When an eval result looks as though a mechanism such as a tool or a memory store does nothing, first establish that the mechanism is connected at all. In your case, confirm that the tool shows up in the agent's tool list. With a memory store, you would write a value and read it back through the path the eval uses. Only after that end-to-end probe passes does the score tell you anything about whether the model can do the task.